**Two identical errors with different futures**

A comic-reader app requests proofs for two log positions and gets `404` for both. One number came directly off an Access Transparency event; the other was typed into a spreadsheet by hand. The developer searches the responses for a difference and finds none.

On `GET /v1/compliance/transparency_log/inclusion` (transparency log, beta, Compliance API), `404` means the latest published checkpoint, the log's signed statement of its contents, does not cover that position. The response gives no reason.

Where the number came from decides what to do. For a `transparency_log_leaf_index` read off a served event, the error is transient: a covering checkpoint follows shortly, so wait briefly and retry. For any other position, such as one the Activity Feed never served, coverage may never come. The hand-typed value should be compared with the feed before anyone retries it.